The pre-built environment worker is provided in the SDKs and CLI for the Claude API, where it orchestrates sessions with self-hosted sandbox environments. As part of that job it automatically calls the beta environment work endpoints, among them Record Heartbeat (`POST /v1/environments/{environment_id}/work/{work_id}/heartbeat`), which maintains the lease on a work item. These endpoints are documented purely as a reference, and a developer has no need to invoke them directly.